A developer running a recipe-suggestion app notices that a few of Claude's replies come back wrong, and she wants to report them to Anthropic. Her logs hold only timestamps and prompt excerpts, which do not point to one particular call.

The Anthropic Python SDK puts an identifier on every response object: `_request_id`. The SDK fills it from the `request-id` HTTP header, and it is the value to log when reporting failures to Anthropic.

```python
import anthropic

client = anthropic.Anthropic()
message = client.messages.create(
    model="claude-opus-5-6",
    max_tokens=1024,
    messages=[{"role": "user", "content": "Suggest a dinner using leeks."}],
)
print(message._request_id)  # req_018EeWyXxfu5pfWkrYcMdjWG
```

Once she writes `message._request_id` into the log entry for each Claude API response, her report on a bad recipe can name the request that produced it.